Built-in tips can keep showing in Claude Code's spinner even after you ask for your own tips only. That happens when Claude Code fails to load any of yours, perhaps because the file named in `tipsFile` is missing or all entries are invalid; it prefers the built-in rotation to an empty spinner. Once your tips load, the built-in ones are hidden. The switch for this is `"excludeDefault": true` inside `spinnerTipsOverride`, and it counts only in user, `--settings` or managed settings.